**I thought a plugin with no `version` always fails a version range. Is that true for plugins synced from claude.ai too?**

No, that rule covers `npm`, `archive`, and `command` sources, where a `plugin.json` without a version satisfies no constraint. The claude.ai case is more lenient.

When your plugin is turned on from a claude.ai account, Claude Code loads it as `<name>@synced`. For a dependency entry that names a marketplace and sets a range:

```json
{ "name": "secrets-vault", "version": "~2.1.0", "marketplace": "your-marketplace" }
```

Claude Code checks the range against the installed copy's version if the dependency came from that marketplace. If the entry is met by a same-named claude.ai plugin instead, the range is checked against that plugin's `version`, and a claude.ai plugin that states no `version` passes.